**Q: I've never run `/deploy-checklist` from the Engineering plugin. What does the output actually look like?**

You get a Markdown document built from a template. In the Engineering plugin of Anthropic's knowledge-work-plugins repository, that template opens with a heading carrying the service or release name, followed by a line for the date and the person deploying:

```markdown
## Deploy Checklist: [Service/Release]
**Date:** [Date] | **Deployer:** [Name]
```

Four parts come after that header, in this order: Pre-Deploy, Deploy, Post-Deploy and Rollback Triggers. The first three are lists of checkboxes to tick off as the work proceeds. Rollback Triggers is a plain bulleted list of conditions with placeholders for you to fill in.